**A note to a new teammate: what our chat backend has to keep**

You asked why our Python service stores so much when Claude does the talking. The Claude API is stateless: a request to `client.messages.create` is answered from what that request contains. Our code holds the conversation and sends the whole of it on every call. A message thread is the one exception to resending the full history, and this service doesn't use one.

Every exchange therefore leaves two records, the question before the call and the answer after it:

```python
import anthropic

client = anthropic.Anthropic()
messages = []

def ask(user_message):
    messages.append({"role": "user", "content": user_message})
    response = client.messages.create(
        model="claude-opus-5-6",
        max_tokens=16000,
        messages=messages,
    )
    print(response._request_id)
    assistant_message = next(
        (b.text for b in response.content if b.type == "text"), ""
    )
    messages.append({"role": "assistant", "content": assistant_message})
    return assistant_message
```

Call `ask("My name is Alice.")` and then `ask("What's my name?")`. Claude Opus 5.6 can answer "Alice" because the second request carries the first question and its reply.

The `print` line is there on purpose too. The Anthropic Python SDK takes the value of the `request-id` HTTP header and puts it on each response object as `_request_id`, a string such as `req_018EeWyXxfu5pfWkrYcMdjWG`. When we report a failure to Anthropic, that ID goes in the report, so it needs to be in our logs.

You may want to remove the line because Python names that start with an underscore usually signal internals. Leave it in. `_request_id` is a public property in spite of the prefix, and application code is meant to read it.